`BUSINESS_RULES.md` is the file of business rules that the Code Modernization plugin for Claude Code extracts from legacy code. The plugin's README suggests that a business expert per domain review it, with the `modernize-review` command following. It also names where that expert should begin: the P0 rules, which are the critical ones among the rules found, and the closing question list.